Organization scope lets a personal or service account Developer API key work in several workspaces. It also creates two opposite rules for the `anthropic-workspace-id` header. Claude API requests made with such a key must always carry the header, with the ID of the workspace to use. Admin API requests must go without it, because the Admin API refuses the header. Whether to send it therefore depends on which API the request targets.